A search advertising specialist wants a repeatable way to begin each round of ad writing, with drafts checked against her company's voice and product facts. She is curious how another marketer arranged this.

Anthropic's January 2026 article describes the setup of its growth marketer Austin Lau. His Google Ads copy workflow begins when he types a custom slash command that he created in Claude Code for responsive search ads (RSA):

```
/rsa
```

Claude Code then asks for campaign data, existing copy and keywords. It cross-references those inputs against Agent Skills that Lau created for three things: Anthropic's brand tone and voice, product accuracy, and Google Ads RSA best practices. Both the command and the skills were his own creations. The article notes that the output is just a starting point, which Lau goes on to refine.